Tomasz, a student learning to build on the Model Context Protocol (MCP), types a request to Claude: "calculate the square root of 3 using JavaScript." Code runs and a number comes back. He pressed no run button and chose nothing from a menu, so he wonders who started the execution.

Claude did. It read the request and decided to use a JavaScript execution tool to run the calculation. This is what "model-controlled" means for MCP tools: the model chooses when to call a function and then uses the result directly.

The example helps Tomasz separate the three MCP server primitives. His message stated a goal, but the choice to call the tool was Claude's. With a resource, application code would have made the decision. With a prompt, he would have launched a predefined workflow himself.